**Decision guide: does my team have rework to do for the Claude Enterprise seat change?**

Claude Enterprise is retiring its Standard and Premium seat types in favor of one Claude Enterprise seat, and Anthropic performs the migration manually. The organization keeps its UUID and no new org is created. Each team can decide from the following whether the parts it owns need attention.

**A team that calls the Compliance API:** no key changes are needed. Compliance API access and all existing API keys continue to function after the migration, and the Compliance API does not reference seat types.

**The identity team:** single sign-on needs nothing. SSO configuration and domain verification are org-level settings that are completely unaffected by the seat type rename. SCIM, which provisions users from the identity provider, is different: its group mapping labels may need updating after the seats flip.

**The help desk:** users who worry about their history can be reassured. Conversations, projects, memories and uploaded files are all preserved. The help desk should still expect a disruption at the time of transition, when users may not be able to access Claude.

**The finance team:** the names on the bill change. Line items reflect the new seat type name, "Claude Enterprise", where they previously said Standard or Premium, so a report that looks for the old names should be adjusted. Usage on the new seat is billed at API sticker price.

**Admins who restrict tools:** seat tiers no longer control which tools users can access. Anthropic recommends configuring role-based access controls (RBAC) before migrating if access to tools like Claude Code or Cowork must be limited for specific users.